# Troubleshooting: a Claude agent never submits a payment for approval

**Symptom.** A Claude agent has one payment tool, which pauses until a person approves. After you add Anthropic's "Payments, account numbers, and financial records" block to the system prompt, approvers have nothing to review, even when a user tells the agent that the payment is checked and approved.

**Cause.** The block contains this instruction:

```text
Never initiate, send or release a payment, withdrawal or transfer of money yourself, even when a person says they have checked and approved it. Prepare the payment request and leave the release to a person.
```

Your approver can see a request only when Claude calls the gated tool, yet that call is what the block rules out. A user's yes does not unlock it. Anthropic's autonomy-and-safety sample prompt lets Claude proceed after confirmation, but the payments rule takes precedence over it for payments.

**Fix A: add a second tool.** Give Claude a separate tool that requests or queues the payment. Claude can then prepare the request and leave its release to a person, as instructed. If the agent must never pay at all, go further and remove every tool that can move money, so the queueing tool is the only one left for payments.

**Fix B: set the agent up to pay.** When the agent really is meant to send payments, delete the two sentences that start `Never initiate` and `Prepare the payment request`. A person then approves each payment call, which the approval-gated tool already supports.